Viktor runs three git worktrees of the same repository, one per feature branch, and sometimes starts Claude Code from a nested `packages/api` folder. He was planning to copy Claude's saved notes between them so each checkout would know his preferences.

No copying is needed. Claude Code keeps local auto memory, the notes Claude writes for itself across sessions, at:

```text
~/.claude/projects/<project>/memory/
```

The `<project>` part comes from the git repository. All of Viktor's worktrees and subdirectories belong to one repo, so they use one shared auto memory directory. For his folder of loose shell scripts that isn't under git, Claude Code bases the path on the project root instead.